# An email to a new teammate about the three Amazon clients in the Anthropic Python SDK

Hi Priya,

You asked why three class names turn up when you look for a way to call Claude on Amazon's cloud from Python. There are two separate offerings, and one of them has two endpoints.

The first offering is **Claude Platform on AWS**. Its client in the Anthropic Python SDK is `AnthropicAWS`, which is in beta. It takes a workspace ID, either from the `workspace_id` constructor argument or from the `ANTHROPIC_AWS_WORKSPACE_ID` environment variable. Its dependencies come from the `aws` extra:

```bash
pip install "anthropic[aws]"
```

The second offering is **Amazon Bedrock**, where the endpoint decides the class. For the `bedrock-mantle` endpoint, import `AnthropicBedrockMantle`. For the `InvokeModel` API on the `bedrock-runtime` endpoint, import `AnthropicBedrock`. You don't need a separate install for each, because a single extra serves the pair:

```bash
pip install "anthropic[bedrock]"
```

```python
from anthropic import AnthropicAWS            # Claude Platform on AWS (beta)
from anthropic import AnthropicBedrockMantle  # bedrock-mantle
from anthropic import AnthropicBedrock        # InvokeModel on bedrock-runtime
```

All three imports read `from anthropic`, which can be confusing next to those install commands. An extra is the bracketed name that tells pip to add more dependencies; it isn't where the class lives. The base `anthropic` package contains six platform client classes: the three above, plus `AnthropicVertex`, `AnthropicGoogleCloud` and `AnthropicFoundry`. The extras `aws`, `bedrock`, `vertex` and `google_cloud` supply what those clients need in addition.

Before you write any code, find out whether your project runs on Claude Platform on AWS or on Bedrock, and if it's Bedrock, which endpoint.

Tomás